**Operator-only authentication: mechanism and risk**

Operator-only authentication is how Linked billing (Claude Platform OAuth, a Beta Service) works by default. Your operator service account bills any linked customer by naming the customer's user profile and setting `bill_to: "user_profile"` in `billing_policy`. The customer's OAuth access token isn't involved, so billing carries on after that token expires. The weakness is that a bug which names the wrong user profile can bill the wrong customer.